**sec-default's three grounds for refusing a user-tier caller**

sec-default, the security mod built into Claude Code, refuses a `$.tool.call` or `$.mcp.call` from the `user` tier (plugins a person installs) when the call repeats a remembered model call, writes or names a settings file, or writes a listed mod. Such a plugin's Write, Edit or NotebookEdit is looked at again at `tool.run`. The same three grounds apply to user-tier callers of `fs.write`, `process.run` and `process.spawn`. The mod hears `$.fs.remove`, `$.fs.rename` and `$.fs.copy` as `fs.write` of each path they change.